**Automating marketing videos with several Claude requests**

Suppose a marketing tool must produce and publish social media videos without manual work. It can begin by finding related trending topics on Twitter. Claude then picks the most interesting topic, researches it in a further step, and afterward writes a short format video script. An AI avatar and text-to-speech turn the script into a video, and the tool finally posts that video to social media. Arranging the job as six ordered steps, with no single massive prompt to the Claude API, is an example of a chaining workflow.